# A pairing session on deferring the browser toolset

Two engineers are preparing a Messages API request in Python that includes Claude's browser use tool.

**Mira:** I want `browser_toolset_20260801` deferred for tool search. Where does that setting go?

**Tomas:** Inside `configs`. Apart from `type`, the entry takes `configs`, `cache_control`, and `allowed_callers`. `configs` is keyed by member name, and every member accepts `enabled` and `defer_loading`.

**Mira:** Then I'll set `defer_loading` on `navigate` and stop there. You told me `configs` only has to list what changes.

**Tomas:** It does, and that is the catch. An omitted member keeps its default, which for `defer_loading` is `false`. The value has to resolve identically on all enabled members, so one `true` among many `false` values breaks the rule.

**Mira:** Which members count as enabled?

**Tomas:** `enabled` starts as `true` for everything except `javascript_exec`, `file_upload`, `read_console`, and `read_network`. Leave those four off and you have 27 members to set.

```python
members = [
    "navigate", "screenshot", "zoom",
    "left_click", "right_click", "middle_click", "double_click",
    "triple_click", "hover", "left_click_drag", "left_mouse_down",
    "left_mouse_up", "mouse_move", "scroll", "scroll_to",
    "type", "key", "hold_key", "wait",
    "read_page", "find", "get_page_text", "form_input",
    "new_tab", "list_tabs", "switch_tab", "close_tab",
]

browser_tool = {
    "type": "browser_toolset_20260801",
    "configs": {name: {"defer_loading": True} for name in members},
}
```

**Mira:** Suppose we switch on `read_network` later.

**Tomas:** It becomes an enabled member, so it needs the matching value too:

```python
browser_tool["configs"]["read_network"] = {"enabled": True, "defer_loading": True}
```

**Mira:** And if we weren't deferring at all?

**Tomas:** The object would shrink to the real differences, such as `{"read_network": {"enabled": True}}`, with every unlisted member left as it is.